**Once I've downloaded a full entry bundle, could its contents be different next month?**

No. Full tiles in the Access Transparency transparency log (beta) are immutable, and that holds for both kinds the Compliance API serves: hash tiles, which contain SHA-256 hashes, and entry bundles, which contain the leaf entries. A full one arrives with this header:

```
Cache-Control: private, max-age=604800, immutable
```

The `max-age` of 604800 seconds equals seven days, and the response is marked `private`. The lifetime is an HTTP caching instruction, and the full tile itself does not change after it passes. The guarantee does not extend to partial tiles, requested with the `.p/{width}` suffix. Those are superseded as the tree grows and come with `Cache-Control: private, no-store`.